**Viewing output, downtime and scrap over longer spans**

A reader who wants more than a single day can widen the view to the Monday-to-Sunday week around the chosen day, or to the month from the 1st up to that day. Until the month's last day, the monthly view carries the mark "Partial month". A click on a day inside any breakdown opens that day. Only Output, Downtime, and Scrap, cost and quality respond to the change. This is the Day / Week / Month control on the morning-plant-pulse short Operations page in the Claude for Manufacturing plugin.